Support for citable documents in client-side tool results was added to the Claude Platform on September 3, 2025. A tool result is what a tool call hands back to Claude, and this launch concerned the results of client-side tools. From that date, such a result could include documents that were citable, meaning Claude's response could cite them.